**`/claude-api managed-agents-secure`**

`managed-agents-secure` is a command of the Claude API skill that ships with Claude Code. It checks an agent, its environments, and its vaults against Anthropic's guide to securing a deployment of Claude Managed Agents (beta).

```text
/claude-api managed-agents-secure
```

The command changes nothing. Its report lists each setting to change along with the recommended value, and it lists the questions only you can answer.